# How to check which thinking settings a Claude model accepts

Two `thinking` settings reduce how much a Claude model thinks. `thinking: {type: "disabled"}` turns thinking off, and `thinking: {type: "between_tools"}` turns off up-front thinking. The Models API tells you which of them a model accepts.

1. Call the List Models endpoint (`models/list`). Each available model includes a `capabilities` object, along with the token limits `max_input_tokens` and `max_tokens`.
2. Read `thinking.types.disabled.supported`. A value of `false` means that the model rejects `"disabled"` with a 400 error. A model with no thinking support reports `true`.
3. Read `thinking.types.between_tools.supported`. Here too, `false` means that the model answers the setting with a 400 error.
4. Pick a setting whose flag is `true`.

This Python function takes one model entry, parsed into a dictionary, and prefers turning thinking off entirely:

```python
def reduced_thinking(model):
    types = model["capabilities"]["thinking"]["types"]
    if types["disabled"]["supported"]:
        return {"type": "disabled"}
    if types["between_tools"]["supported"]:
        return {"type": "between_tools"}
    return None
```

Given the entry for Claude Sonnet 5.5, the function returns `{"type": "between_tools"}`. That model reports `thinking.types.disabled.supported` as `false` and `thinking.types.between_tools.supported` as `true`.

5. Keep error handling around the request. With either setting, a `true` flag leaves room for rejection on other grounds. The effort level is one such ground: a model may not allow a given level with thinking off, or may not allow it together with `"between_tools"`.